**The image content block in the Claude Messages API**

An image block, written `{"type": "image", "source": {...}}`, lets Claude look at a picture (vision). It goes inside a user message whose `content` is a list of blocks instead of a string, next to a text block that carries the question. The Python SDK examples order the list with the image first and the text second:

```python
response = client.messages.create(
    model="claude-opus-5-6",
    max_tokens=16000,
    messages=[{
        "role": "user",
        "content": [
            {"type": "image", "source": {"type": "url", "url": "https://example.com/image.png"}},
            {"type": "text", "text": "What's in this image?"}
        ]
    }]
)
```